A professor oversees law students who represent real clients in housing and family matters. She wants software help with intake and deadlines, but she does not want it doing work the students should be learning, and the right balance differs between the two practice areas.

The Legal Clinic plugin for Claude gives supervisors that control. It handles client intake, deadline tracking, case memos, and supervisor review queues. Supervisors set a pedagogy dial per practice area, which controls how much the plugin does versus how much the student does. Because the dial is set by practice area, she can choose one level for housing and another for family matters. Anthropic states that the plugin is built within ABA Formal Op. 512. It can run in Claude Cowork and the Microsoft 365 add-ins for desktop use, with a human in the loop.